A freelance developer has an afternoon to see a working AI storefront on her laptop before quoting a client. The demos in Anthropic's `anthropics/commerce-agents` repository give her that, provided she has Python 3.11+ and Node 22.

```bash
git clone https://github.com/anthropics/commerce-agents.git && cd commerce-agents
python3 -m venv .venv && source .venv/bin/activate
pip install -r requirements.txt
cp .env.example .env
(cd examples && npm ci)
python scripts/run_demo.py retail
```

The `pip` step installs the seven packages and their pinned dependencies. After copying `.env.example`, she adds her `ANTHROPIC_API_KEY` to `.env`. A single `npm ci` in `examples` suffices because the eight web apps share one workspace. The final command starts the retail example, with the API on port 8000 and the storefront on port 3000.